**Q: Claude Agent SDK: what happens when a `PreModelSwitch` or `WorktreeCreate` hook callback times out? Does Claude Code go ahead anyway?**

Neither action goes ahead. For `PreModelSwitch`, Claude Code blocks the model switch, because a hook that doesn't answer hasn't approved it. This event's default timeout is 30 seconds, shorter than the 600 seconds most events get. For `WorktreeCreate`, worktree creation fails with an error. In both cases Claude Code cancels the callback and discards its output. When the callback simply needs more time, raise the `timeout` field, measured in seconds, on its `HookMatcher`. `PostModelSwitch` is handled differently: after a timeout on that event, Claude Code logs the failure and continues.